`MEETING_FAIL_MEETING_NOT_EXIST` and `MEETING_FAIL_MEETING_NOT_START` are two join errors that the Meeting SDK Bot (Linux) guide, in the partner-built Zoom plugin, treats as retriable under a time condition. The first is described as "Meeting not started", and a bot should retry it only if the meeting's end time has not yet come. The second is described as "Meeting hasn't started", and a bot should keep retrying it until the start time.